**Q: I have five auth headers of roughly 4,000 bytes each for a Claude OpenTelemetry destination. Each is under the max, so am I fine?**

No. Every value fits the per-value limit, but together they come to about 20,000 bytes, which exceeds the combined limit. These limits apply to a destination that receives Claude API spans:

| Setting | Limit |
| --- | --- |
| Request headers | 20 |
| One header name | 128 bytes |
| One header value | 4,096 bytes |
| All names and values combined | 16,384 bytes |
| An endpoint URL | 2,048 characters |

The combined figure counts header names as well as values. Header limits are measured in bytes, while the URL limit is measured in characters.